**Team conventions for web tools on Claude Managed Agents**

These conventions cover how our agents use `web_search` and `web_fetch`, the two tools that run on Anthropic's servers.

**1. One environment per kind of work.** An environment is a reusable container template. We keep a data visualization environment and a web development environment, since their package sets differ. Add a new one when a use case needs a different container setup.

**2. Web tools are off unless the job needs the web.** Set `enabled: false` for both tools. An agent that plots a supplied spreadsheet has no use for search.

**3. Put tool settings on the tool.** `enabled`, `allowed_domains` and `blocked_domains` belong on the tool's `configs` entry in the agent toolset. They are not fields of the environment's `networking` block.

**4. Know what your environment does to these tools.** With `limited` networking (deny by default), the `allowed_hosts` list applies to both tools. With `unrestricted` networking, or in a self-hosted environment, the environment does not limit them at all. An agent on one of those gets no host filtering from its environment, so rule 2 and the tool's own domain lists carry the weight there.

**5. Grant web access in two places under `limited`.** List each needed site in the environment's `allowed_hosts`, then list it again in the tool's `allowed_domains`. Where the goal is to shut certain sites out, set `blocked_domains` on the tool instead. Anything placed in `allowed_hosts` becomes reachable from the sandbox too.

As an example, a web development agent that reads a framework's reference site at `docs.example.com` gets this environment setting, plus the same site in the `allowed_domains` of `web_fetch`:

```json
{
  "networking": {
    "type": "limited",
    "allowed_hosts": ["docs.example.com"]
  }
}
```